**I'm about to mount an open-source GitHub repo with lots of outside contributors into a Managed Agents session. Anything I should check first?**

Audit its `.claude/skills/` directory before you mount it. Claude Managed Agents scans that root directory at session start for any repository mounted via the `github_repository` resource, and loads the skills there as agent instructions without a review step.

The risk comes from the session's tools. With `bash`, which executes shell commands, or `web_fetch`, which retrieves content from a URL, instructions injected through a skill have real capability to act. Mount only repositories that you trust, and when external contributors can get commits in, read through the skill content yourself beforehand.